Long transit timetables come back whenever a city trip planner's search function runs, and travellers keep asking about the same routes within a chat. The Python developer wants those timetables cached.

Prompt caching on tool results fits, and the Python SDK's tool runner (beta) lets the loop add it. Start each turn with `tool_response = None`, and fetch a response only when Claude stopped to call a tool. The response is a dict with `"role": "user"` and a `"content"` list. Mark each `tool_result` block, then append.

```python
runner = client.beta.messages.tool_runner(
    model="claude-opus-5-6",
    max_tokens=1024,
    tools=[search_timetables],
    messages=[{"role": "user", "content": "How do I reach the zoo on Sunday?"}],
)

for message in runner:
    tool_response = None
    if message.stop_reason == "tool_use":
        tool_response = runner.generate_tool_call_response()

    if tool_response is not None:
        for block in tool_response["content"]:
            if block["type"] == "tool_result":
                block["cache_control"] = {"type": "ephemeral"}
        runner.append_messages(message, tool_response)
```

The last call stops the runner from appending the unmodified result.